Priya is a backend developer who is reading Anthropic's Claude Agent SDK recipes. She wants to give her own agent a shortcut that a user triggers with a slash and a name, and she is looking for a small working definition that shows where such a thing is stored and how it is labelled.

The chief_of_staff_agent example in the `claude_agent_sdk` folder of the claude-cookbooks GitHub repository has one. It defines a custom slash command in a Markdown file, `.claude/commands/slash-command-test.md`. The file opens with YAML frontmatter, a block of settings between two lines of three dashes:

```
---
name: slash-command-test
description: example of how a slash-command works
---
```

The `name` field gives the command its identifier, `slash-command-test`, which matches the file name. The `description` field states the purpose: the command is there as an example of how a slash command works.